An engineer who juggles several Claude API credentials can tell from a response which organization and workspace stood behind the call. The ID of the organization that owns the credential is in the `anthropic-organization-id` header. The ID of the workspace that the credential resolved to, a value such as `wrkspc_01AbCdEfGhJkLmNpQrStUvWx`, is in `anthropic-workspace-id`. Calls that resolve to the organization's default workspace return the workspace header too.